`httpx.Client is httpx2.Client` evaluates to true in an application that ran `httpx2.alias_httpx()` at the top of its entry point. From that moment, `import httpx` returns the `httpx2` module itself, the maintained fork used by `anthropic` Python SDK 1.x. The application's own `httpx` code and the SDK consequently work with the same classes. The alias must precede any import of `httpx` or `httpcore`, or it raises `RuntimeError`, and libraries must not add it for their users.

```python
import httpx2

httpx2.alias_httpx()

import httpx

assert httpx.Client is httpx2.Client
```